**Q: I put a few buttons in my Claude Code mod's pane and gave them keys, but pressing those keys just types into the prompt. What am I missing?**

Your pane doesn't have keyboard focus yet. A mod is a Claude Code plugin whose code can draw its own interface, such as a pane or a band above the prompt. When the user presses a key, Claude Code decides which of your controls the key is for and runs that control's callback, but it does so only while your pane or band has keyboard focus.

Two cases work without that focus: a digit hotkey on the band, and an `action` binding. Everything else waits until the pane or band is focused, for example after the user presses Ctrl+X then Tab.